**Troubleshooting: following "Introduction to Evals" on a cloud platform**

The code in the Claude Academy course "Introduction to Evals" calls the Claude API. Learners who reach Claude through Amazon Bedrock or through Claude Models on Google Cloud (Google managed) can run into the problems below. An eval here means a test on your own cases that gives a number to decide from.

**Symptom: the Batch API step from "Evals in production" can't be reproduced.**
Check which platform you are on. The Batch API that this lesson uses is unavailable on Amazon Bedrock, and it is also unavailable on Claude Models on Google Cloud (Google managed). The limit comes from the platform, and the course's code targets the Claude API.

**Symptom: the judge from "Build a minimum viable eval" won't run on Google Cloud.**
The judge is the grading part of that lesson's eval. On Claude Models on Google Cloud (Google managed), it runs only when your organization's policy allows structured outputs. Find out what that policy permits before you look for a bug in your own code.

**Symptom: you have reached the point of building your own eval and cannot begin.**
Three things are required: a Claude Console account, an API key, and real inputs paired with their expected answers. Confirm that you have all three. The inputs and expected answers are yours to supply, since the eval tests your own cases.